`get_alerts`, a tool in the example Rust weather server for the Model Context Protocol (MCP) built with `rmcp`, treats a US state with no active alerts as a normal result. Its structured content, the JSON returned beside the text, is then an empty array and no error is raised. The tool collects the alerts into a `Vec<Alert>` named `alerts`, and an empty vector reaches the result-building helper `dual_channel_result` just as a full one does:

```rust
dual_channel_result(text, &alerts)
```